**Does `cache_miss_reason.type: "unavailable"` mean my request failed?**

*My model, system prompt and tools are the same as last turn, so I can't tell what it's pointing at.*

Your request was processed normally. In Claude API cache diagnostics, which compares a request with the previous one, `unavailable` means diagnostic information was not available for this request.

One case it covers is when `model`, `system` and `tools` match but another prompt-affecting parameter differs:

- `tool_choice`
- `thinking`
- `context_management`
- `output_config`
- `output_format`
- the set of active `anthropic-beta` headers

It also covers very long conversations in which the divergence lies beyond the comparison horizon, the limit of how far the comparison reaches.